List Files (`GET /v1/files`) in the beta Files API is called on the Claude API at `https://api.anthropic.com/v1/files`. The curl command below sends two headers: `anthropic-version` set to `2026-10-21`, and `Authorization` carrying the API key from the `ANTHROPIC_API_KEY` environment variable as a bearer token. A 200 response contains file metadata in `data` and a cursor in `next_page`.

```bash
curl https://api.anthropic.com/v1/files \
    -H 'anthropic-version: 2026-10-21' \
    -H "Authorization: Bearer $ANTHROPIC_API_KEY"
```